**Kickoff minutes: Enterprise Frontier Safeguards on Claude Models on Google Cloud (Anthropic managed)**

*Attending:* platform lead, cloud admin, Organization Admin, review lead.

**1. Why planning comes first.** The platform lead opened by noting that Enterprise Frontier Safeguards (EFS) is in beta and that some setup choices can't be undone. The group agreed to settle three matters before anyone changes a setting: the list of workspaces that will use EFS, the cloud account and region for the Google Cloud Storage bucket, and the people involved.

**2. Order of work.** Setup has three parts, and each one gets its own ticket:

1. Add cloud resources, meaning the storage bucket and the encryption key.
2. Turn on EFS for a workspace.
3. Check the setup.

All three tickets stay blocked until the organization has access to EFS. Setup also needs `roles/claude.admin` on the Google Cloud project whose organization will use EFS.

**3. Owners.** The cloud admin runs a setup file supplied by the Claude Console. That file creates the bucket and a key and grants Anthropic access. The Organization Admin then works in the Claude Console to connect the bucket, turn on EFS workspace by workspace, and attach a key if there is one. The review lead's team reviews Safety Cases once EFS is running.

**4. Cost.** The review lead asked whether EFS has a fee. Anthropic doesn't charge for it. The cloud provider does bill for storage, reads, writes and key operations, along with any network transfer that applies. The cloud admin added that Anthropic reads and writes the bucket from its own regions, which can affect transfer costs and belongs in the region discussion.

**Actions.** The platform lead drafts the workspace list. The cloud admin proposes an account and a supported region.